Fullscreen rendering in Claude Code is a research preview feature. Testing has covered common terminal emulators, so less common terminals or unusual configurations may show rendering issues. There are two ways to report one: run `/feedback` inside Claude Code, or open an issue on the claude-code GitHub repo at https://github.com/anthropics/claude-code/issues. Either report should include the name and version of the terminal emulator.